**Q: What HR records does the Justworks server for Claude actually cover?**

Its listing in the Claude marketplace names five kinds of records. The Justworks Official MCP Server, which links a company's Justworks account to Claude, gives HR admins access to:

- member rosters
- payroll history
- paystubs
- time-off balances and requests
- deduction information

The server's tools, meaning the named operations that it offers, line up with these categories. Examples are `list_members` for rosters, `list_payrolls` for payroll history, `get_paystub_by_id` for paystubs, `list_time_off_requests` for time off and `list_deductions` for deductions.